> Session stuck idle on `retries_exhausted`, never resumed. Do I have to throw it away to get my workflow results?

No, a Claude Managed Agents (beta) session in that state can be recovered. The stop reason means that the agent's turn failed on an error, so begin with the diagnosis: find the `session.error` event that preceded the idle, read it, and fix what caused it.

With the cause fixed, choose one of two routes. You can send a `user.message` to the session. Alternatively, read the `result` of each workflow run yourself, as reported on its `workflow_run.status_ended` event.

This procedure is for a session that stays idle. When a run has ended and the agent hasn't read its result, the server starts a new turn unprompted, and you simply wait for the next idle.